Someone who finds a security vulnerability related to Claude.ai or to its Model Context Protocol (MCP) integration should keep it out of public GitHub issues and take it to Anthropic's responsible disclosure program instead. The address for that program is https://www.anthropic.com/responsible-disclosure. Both instructions come from the security policy of anthropics/claude-ai-mcp, the file SECURITY.md, even though the same GitHub repository does use issues for bug reports and feature requests.